# Design note: standardizing our agents on the Claude Agent SDK

## Situation

We maintain two agents. The first is a Python coding helper built on the Claude Code SDK. The second is a prototype on the OpenAI Agents SDK that does no coding work. We want both on one library.

## Choice of library

The Claude Code SDK now goes by the name Claude Agent SDK. The rename signals that the SDK's capabilities extend to building AI agents for tasks other than coding, which covers the kind of work the prototype does. For the coding helper, the move is to the renamed version of the library it already uses.

## Plan for the Python coding helper

We treat this as a code change that needs review. Claude Agent SDK v0.1.0 brought breaking changes for Claude Code SDK users, made to improve isolation and to make configuration explicit. One is a type rename in Python: `ClaudeCodeOptions`, the object we pass settings in, became `ClaudeAgentOptions`. Our setup code will look like this:

```python
from claude_agent_sdk import query, ClaudeAgentOptions

options = ClaudeAgentOptions(model="claude-opus-4-7", permission_mode="acceptEdits")
```

The reviewer should confirm that no `ClaudeCodeOptions` reference survives, and should check the helper against the other v0.1.0 breaking changes before approval.

## Plan for the prototype

This agent comes from a different library, so it follows a different guide. The OpenAI Agents SDK migration recipe takes a single worked example and maps every OpenAI Agents SDK primitive, meaning each of its building blocks, onto the Claude Agent SDK. We will list the primitives that the prototype uses and port each one according to that mapping.